Before every client meeting, an account manager downloads proposals from Google Drive, copies email threads out of Gmail, pastes in Slack messages, and uploads the whole pile to Claude to get a briefing. The gathering takes longer than reading the briefing does.

Her company has the Claude Enterprise plan, which includes connectors for workplace tools. A connector links Claude to a tool where the team's work already lives. The connectors cover Google Drive, Gmail, Google Calendar, GitHub, Microsoft 365, and Slack.

Once Claude is connected to Drive, Gmail, and Slack, it can search and retrieve context from her existing documents, emails, and team communications with no manual uploads. Adding Google Calendar brings her calendar into reach too, and colleagues can connect GitHub or Microsoft 365 for their own work.